A database administrator uses vim-style editing in Claude Code and wants to find a prompt from his history. Before he switched editing styles he pressed Ctrl+R for this. He would also like a quick way to bring up help without typing a command.

Vim mode in Claude Code, enabled with the Editor mode setting in `/config`, offers a single key for each need. In NORMAL mode, the mode for vim commands, `/` opens history search, the same as Ctrl+R in standard mode. Also in NORMAL mode, `?` shows the help menu, which is vim behavior.

Both keys have these meanings in NORMAL mode specifically. If he is in INSERT mode and typing text, he first presses Escape, which switches from INSERT to NORMAL without triggering `chat:cancel`. Then he presses `/` to search his history or `?` for help.